**What happens if I type just a domain into the Inspector's card import? And does localhost work for testing?**

A bare domain is treated as an AI Catalog lookup. An AI Catalog is a file in which a domain lists several MCP Server Cards, the JSON documents that describe remote servers. In the MCP Inspector web client (2.21.0 or later), entering `example.com` under **Add Servers → Import from Server Card…** makes it look at:

```
https://example.com/.well-known/ai-catalog.json
```

For a local server, give the full catalog URL. Any URL ending in `/.well-known/ai-catalog.json` is read as a catalog too, so this works:

```
http://localhost:3000/.well-known/ai-catalog.json
```

In both cases you then pick one server from the catalog's entries.